Tomasz, a freelancer building a highlights tool for sales calls, has joined a Zoom meeting from his Windows app, started raw recording, found the presenter's ID, created the renderer and chosen a resolution. No pictures have shown up yet.

The missing step is the subscription. In the raw video capture guide for the Zoom Windows Meeting SDK, shipped with the Zoom plugin in Anthropic's knowledge-work-plugins repository, the app calls `subscribe()` on `videoHelper`, the `IZoomSDKVideoSource*` from `createRenderer()`, passing the user ID and `RAW_DATA_TYPE_VIDEO`. It compares the result with `SDKERR_SUCCESS` and stops on failure. The call returns a status code. The frames themselves arrive asynchronously afterward in `onRawDataFrameReceived()`, the callback on his renderer delegate class.

```cpp
err = videoHelper->subscribe(userId, RAW_DATA_TYPE_VIDEO);
if (err != SDKERR_SUCCESS) {
    std::cerr << "[VIDEO] Subscribe failed: " << err << std::endl;
    return;
}
```